**I've always read token numbers off the response once a call finishes, and I assumed that's the only option with the Claude API. Is there really no preflight check?**

There is one. The Claude API TypeScript SDK (`@anthropic-ai/sdk`) has `client.messages.countTokens`, which counts a request's input tokens before you send that request. Tokens are the units that input is priced in, so the count lets you estimate the input cost in advance.

```typescript
const countResponse = await client.messages.countTokens({
  model: "claude-opus-5-6",
  messages: messages,
  system: system,
});

console.log(countResponse.input_tokens);
```

Give it the `messages` and `system` values you plan to send, then multiply `input_tokens` by the model's per-token input price. The result is an estimate of the input side of the request only.